**Quick tour: what the Claude Code VS Code extension gained in 2.1.277**

The September 18, 2026 release of Claude Code, version 2.1.277, added several controls to the VS Code extension. Three of them have both a clickable element and a typed command.

| Goal | Click | Type |
|---|---|---|
| Sign out | Sign out row in the panel menu | `/logout` |
| Copy an answer | Copy response button on a response | `/copy` |
| See or stop running work | Agent map, with a Stop on each entry | `/tasks` opens the map |

**Running work.** The agent map began listing background shells and other running tasks. If a background shell needs to end, type `/tasks`, find it in the map and press its Stop.

**Spending.** The Account & usage dialog and the session manager both started showing the session's cost and token usage. This addition applies where plan limits do not, namely on Vertex, Bedrock, Foundry or with an API key.

**Archived sessions.** Inactive sessions can be archived automatically. The release added a one-time notice for when that happens, and it put an "Unarchive all" action on the Archived sessions group.

As an example, a developer who uses an API key returns to VS Code and sees the archive notice. She chooses "Unarchive all" on the Archived sessions group and checks token usage in the session manager. Later she types `/tasks` to stop a background shell she no longer needs, then `/copy` to copy Claude's response.